**Decision guide: one bond, a bond portfolio or an equity in the LSEG plugin for Claude**

Before choosing among the workflows of the LSEG plugin for Claude, check the fit. The plugin's marketplace listing says it is designed for analysts, portfolio managers, traders and strategists whose LSEG data entitlements are active. From there, the choice depends on what is being examined.

**Is the question whether a particular bond is rich or cheap?** Choose Bond Relative Value. After pricing the bond, this workflow decomposes the spread into G-spread (the spread over government yields), credit spread and residual. It then runs the bond through rate scenarios as a stress test to reach the rich-or-cheap determination.

**Is the question about a whole set of bond holdings?** Choose Portfolio Review. Four jobs are done in one step: pricing the entire bond portfolio, aggregating risk metrics, projecting cashflows and running scenario analysis. Both this workflow and Bond Relative Value involve scenarios, so scope is the deciding factor. One looks at an individual bond's spread, and the other looks at the portfolio as a whole.

**Is the question about equities rather than bonds?** Choose Equity Research. Its output is a research snapshot, and it draws on four inputs:

1. IBES consensus estimates
2. historical fundamentals
3. price performance
4. macro context

These are combined into an investment thesis.